**Q: I'm looking over what the Orshot connector lets Claude do in my account. Which tools handle authorization, uploads, brand assets and removing things?**

The Orshot connector's listing in the Claude marketplace includes these account, upload, brand and cleanup tools:

```
orshot_auth_status
orshot_create_upload_url
orshot_confirm_upload
orshot_create_image_upload_url
orshot_confirm_image_upload
orshot_add_brand_color
orshot_discard_social_post
```

Its delete tools cover brand audio, colors, fonts, images and videos, as well as dynamic URLs, templates, template folders and workflows:

```
orshot_delete_brand_audio
orshot_delete_brand_color
orshot_delete_brand_font
orshot_delete_brand_image
orshot_delete_brand_video
orshot_delete_dynamic_url
orshot_delete_template
orshot_delete_template_folder
orshot_delete_workflow
```

The upload tools come in two pairs, each with a tool named for creating an upload URL and a tool named for confirming the upload. One pair is named for images specifically.